**How to deploy the Launch Radar template**

Launch Radar, in Anthropic's anthropics/claude-for-legal repository, is a Managed Agent cookbook for `POST /v1/agents` that shares its source with the `launch-watcher` Claude Code plugin agent. Its README says that it is a cookbook rather than a product and does not work out of the box: the tracker connection, risk calibration, cadence and memo destination all have to be configured. The steps below cover the tracker, the calibration and the deployment.

1. **Point the template at your tracker.** Edit `mcp_servers` in both `agent.yaml` and `subagents/tracker-reader.yaml` so that it holds your tracker's MCP URL. If you use only one of Jira, Linear and Asana, drop the other two. For a tracker outside that list, swap in the MCP you do use and update the system prompt of `tracker-reader`, the worker that reads tickets.

2. **Supply the risk calibration.** The `risk-classifier` worker reads it from `../../product-legal/CLAUDE.md`. Run `/product-legal:cold-start-interview` to populate the file, or hand-author a CLAUDE.md with "Usually blocks / Usually requires work / Usually FYI" tables before the first scan. With no calibration, the classifier falls back to keyword triggers only, which is noisy.

3. **Export the key and the MCP URLs, then run the deploy script.**

```bash
export ANTHROPIC_API_KEY=sk-ant-...
export LINEAR_MCP_URL=... ATLASSIAN_MCP_URL=... ASANA_MCP_URL=... GDRIVE_MCP_URL=...
../../scripts/deploy-managed-agent.sh launch-radar
```

Set the MCP URLs only for the trackers that you actually use. The orchestrator and `tracker-reader` skip any MCP that isn't configured.